**Q: Added a custom connector. Can Claude use file transfers with it?**

No. File transfers are a beta feature that lets Claude send files to connected apps and save files from them, and Claude can't use that feature with custom connectors. A custom connector is one that points Claude at a remote Model Context Protocol (MCP) server, either an existing server or one you built.

Claude can still access the service behind your custom connector and take action in it. What's missing is the file transfer feature specifically, in both directions: sending a file to the app and saving a file from it. Don't design a custom connector workflow that depends on file transfers.